**Keeping Claude Desktop Code sessions away from machines with no sandbox**

To keep Code off a device on which the sandbox can't run, an administrator deploys a Claude Desktop configuration to it that turns off Code. An SSH host offers a different control: sessions can be refused when the sandbox from the policy fails to start. These measures matter because a shell command running without the sandbox isn't held to the limits. It can read files beyond the working directories, change files beyond the folders in `allowedWorkspaceFolders`, and contact hosts beyond those in `allowedEgressHosts`.